Preventing a new install from reusing an old certificate authority (CA) is the reason to delete credentials when one install leaves a Claude Enterprise MCP tunnel. Backups of them go too, once the CA is unused by every install. On Docker Compose, confirm beforehand that a relocated CA has reached the new first host, the added host that took over the certificate. Then spell out the whole path, so similarly named directories are safe, when removing `data/`:

```bash
sudo rm -r /path/to/mcp-tunnel/data
```